`expires_at` on a restriction tells you when that enforcement action on a Claude Platform user profile ends by itself, and it's `null` when there is no end date. A restriction is a limit Anthropic places on how it serves one end customer. When the restriction does have an end date, you don't need to stop serving that end customer, and it might cover only some models.